**`resume_drops_turn` (Claude Agent SDK for Python)**

`resume_drops_turn` is a `str | None` field of `ClaudeAgentOptions`, default `None`. It accompanies `resume_session_at`, which truncates a resumed conversation at a given message, and it holds the UUID of the user prompt whose turn that truncation discards. Once set, the CLI refuses the resume if the discarded range contains entries not attributable to that turn. It requires Python Agent SDK 0.2.137 or later and Claude Code v2.1.223 or later, and the CLI bundled with those SDK versions covers the Claude Code requirement.

```python
from claude_agent_sdk import ClaudeAgentOptions

options = ClaudeAgentOptions(
    resume=session_id,
    resume_session_at=message_uuid,
    resume_drops_turn=prompt_uuid,
)
```